A developer moving a refused Claude batch request to a different model might wonder what has to change beyond the model name. The conversation history can keep its thinking blocks. What does call for attention is whether the retry suits the model that now receives it, so the items to check before resubmitting the Messages API request are its request settings.